After moving a contract-drafting assistant from the Claude API to Claude Managed Agents on Amazon Bedrock (beta), a developer gets a 400 error each time she creates the agent. Her old definition listed the two built-in internet tools only to switch them off, so she assumed those entries were harmless.

Those entries cause the error. Web search and web fetch are not available in the agent toolset, the agent's set of built-in tools, on Amazon Bedrock. Naming either one in the toolset's `configs` field (`Configs` in C# and Go) returns a 400 error, even when the entry turns the tool off. The fix is to delete both entries from `configs`.

If the assistant later needs to search the web, Amazon Bedrock AgentCore Gateway gives agents their MCP tools, and these include AWS's Web Search Tool.